Work on the WorkOS User Management, User Profile, Admin Portal SSO Connection, or Admin Portal Domain Verification widgets has its own skill in the Claude marketplace. Whether a user is implementing one of these WorkOS Widgets, embedding it, or debugging it, the skill intended for the job is `workos-widgets`, part of the WorkOS plugin.